**Q: I manage search budgets for several clients, and mid-month I always worry that some will blow through their budget while others barely spend. Does Windsor.ai for Search Ads have anything for that?**

The command you want in the Windsor.ai for Search Ads plugin for Claude is this one:

```
/pacing
```

It shows month-to-date ad spend against budget for every connected account, client or brand. Along with that comparison, it includes the ones projected to over-spend or under-spend. That covers both of your worries: the clients heading past their budget and the clients on course to spend less than planned.